Bench researchers, computational scientists and clinical scientists who work in the life sciences have a Claude Academy course aimed at them, and it asks for no AI experience. Someone at the bench who has never used an AI tool belongs to the intended audience as much as a computational colleague does. The course is the beta program AI Fluency for Scientists.